A customer-support team wants its agent to look up orders through an MCP server that fronts a database behind the company firewall. The developer is happy with the agent's code running in Anthropic's cloud, but fears he must move everything onto his own machines just to reach that server.

He doesn't have to. In Claude Managed Agents (beta), an MCP tunnel is how Anthropic reaches MCP servers in your network, and a session in Anthropic's cloud sandboxes can use one to get to a private server, whether it sits in front of a database or an internal API. His session stays in the cloud sandbox and the tunnel supplies the access. Should he later adopt a self-hosted sandbox, where his own worker runs the tool calls, that session can work with tunneled MCP servers or public ones.